# Advice column: my fallback attempt stopped showing its thinking

**Question.** I run Claude Sonnet 5.5 on the Claude API with thinking of type `between_tools`, and I turned on server-side fallback with the `server-side-fallback-2026-07-01` beta. When a safety classifier refuses and Claude Sonnet 5 takes over, no thinking text comes back. Can I force it in the `fallbacks` entry?

**Answer.** What you see is the defined behavior. A `between_tools` request on Claude Sonnet 5.5 that falls back to Claude Sonnet 5 runs that attempt with this setting, and it returns no thinking text:

```json
{ "thinking": { "type": "disabled" } }
```

Repeating `between_tools` on the entry isn't allowed. `thinking` is one of the five keys that an entry takes, with `model`, `max_tokens`, `output_config`, and `speed`, but its type can't be `between_tools`. A sixth key of any kind earns a 400 error.

It helps to know how this beta settles `thinking`, `speed`, `output_config.effort`, and `output_config.task_budget` in general. The entry's value wins. Without one, the request's value applies if the fallback model supports it, and otherwise the model's default applies silently. A `null` on the entry jumps straight to the default, except on `max_tokens`, where it means not set.

Explicit values are held to a stricter standard than inherited ones. An invalid value on a supported field returns a 400 error, such as `speed: "fast"` on an entry for a model with no fast mode. The same `"fast"` inherited from the request just runs at standard speed.

Two cautions apply as you experiment. A second entry won't pick up what you set on the first, because each attempt is the original request plus its own entry. And apart from `usage.speed`, the response won't say what an attempt resolved to.